**Q: I've been staring at this for a while: our service gets a permission error even though it's plainly granted access. It can't be happening. Where do I look?**

Look at the receiver's own log, and do it before touching any grant. The `incident-investigate` checklist in Anthropic's claude-tag-oncall plugin addresses this case directly. When a call passes through an intermediary, the receiver sees the identity of the last hop, such as a proxy or a forwarding service account, and not the identity of the originator. The access granted to your service may therefore not be what the receiver is checking. Its log will show the principal, meaning the identity, that actually arrived.